Renata runs accounts payable at a logistics firm and likes putting software bills on the company credit card. Last month she paid a $12,000 Claude usage invoice that way. This month the annual seat invoice arrived at $64,000, and the payment page offered no card option at all, so she assumed the page was broken.

Nothing is broken. Her company is on a sales-assisted Claude Enterprise plan, where invoices can be settled by bank transfer (ACH or wire) or by credit card, with one threshold: any invoice of $50,000 or more can only be paid by bank transfer. At or above that amount, the credit card option is not shown on the payment page. Renata should pay the $64,000 invoice by ACH or wire, and she can keep using the card for invoices below $50,000.